**Q: Suppose Xero's 1099 summary isn't available. What's plan B in the tax-season-organizer skill?**

Plan B is the bills themselves. In Anthropic's small-business plugin, the skill's year-end directions for Xero tell Claude to call `get_bills` with `include_line_items=true` and status `PAID`, grouping the results by `contact.name`. Bills coded to goods, refunds and transfers are excluded. This read is the second of two: `get_1099_report_summary` comes first, and `get_bills` is used when that summary is unavailable or as a cross-check against it. Each bill is attributed to the year it was paid rather than the year it was dated, because the skill's guide says 1099 totals go by payment date.